**Q: What are my options for getting files to and from other people with Voltn's Claude connector?**

The connector for Voltn, a European file sharing and collaboration platform, covers both directions. For sending files out, it can create share links with precise permissions, and the options named in its Claude marketplace listing are preview only, download, password and expiration. It can also send files by email. For bringing files in, the connector can request files from third parties through deposit links. You might ask Claude for a preview-only link with a password and an expiration, or ask it to set up a deposit link to collect a document from someone else.